**Q: Our ops script regenerates GitHub tokens on a schedule. What does the Go code look like to push a new one into a repository that's mounted in a Claude Managed Agents session?**

Send it to the existing resource with `client.Beta.Sessions.Resources.Update`, a call in the beta namespace of Anthropic's Go SDK. A mounted repository is a session resource with its own ID, and that ID (`repoResourceID` below, obtained from `client.Beta.Sessions.Resources.List`) is the positional argument. The params carry the session's ID and the replacement token:

```go
_, err = client.Beta.Sessions.Resources.Update(ctx, repoResourceID, anthropic.BetaSessionResourceUpdateParams{
    SessionID:          session.ID,
    AuthorizationToken: "ghp_your_new_github_token",
})
if err != nil {
    panic(err)
}
```

`AuthorizationToken` takes a plain Go string here, with no `anthropic.String` wrapper around it.